Callbacks are registered before an action is invoked when an app uses the Zoom Meeting SDK's Electron wrapper in the order the Zoom plugin describes. The app first obtains a service or controller, then registers its event callback(s), next invokes the async action, and finally handles the result or error codes delivered to the callback. These four steps are what the plugin's Meeting SDK Electron architecture guide calls the universal pattern.